**Where exactly does the cache miss begin on Claude Haiku 4.5 once a tool-using turn ends? I assumed only the reasoning before the final answer goes.**

The miss starts earlier than that. Consider this request:

```text
User:      What's the weather in Paris?
Assistant: [thinking 1] [tool_use]
User:      [tool_result, cache breakpoint]
Assistant: [thinking 2] [text]
User:      [text, cache breakpoint]
```

The last user message isn't a tool result, so Claude Haiku 4.5, which by default keeps thinking only for the turn in progress, removes both blocks: `[thinking 1]` before the tool call and `[thinking 2]` before the text answer. The prompt cache misses from the earliest one, `[thinking 1]`. The breakpoint on the `tool_result` doesn't prevent this, because the content cached before it included that block. Tools and the system prompt stay cached. Expect the same from Claude Sonnet 4.5, Claude Opus 4.1, Claude Opus 4, and Claude Sonnet 4 on platforms still serving them.